Priya roasts coffee in a rented garage and wants to sell a monthly bag-of-the-month delivery alongside single bags bought once. She has no online shop yet and is browsing the Claude marketplace for something that covers both kinds of selling.

Subbly is a plugin listed there that fits her question. Its listing calls it "The all-in-one ecommerce platform" and describes it as letting users use AI to launch, run and grow any ecommerce or subscription ecommerce business model. Subscription ecommerce means selling on a recurring basis, which is what her monthly delivery would be, while ordinary ecommerce covers the single bags. By the listing's description, both fall within what Subbly is for.

The description spans all three stages: launching a business, running it and growing it. To use it, Priya would go to the Subbly page in the Claude marketplace and choose "Add to Claude".